Authorized users who need authorized Schwab data sent to approved third-party tools and AI services rely on a connection layer to retrieve it. According to Schwab's disclosures, the Schwab Advisor Services connector, listed in the Claude marketplace, is that layer. The same disclosures say what it is not: it is no AI model, and advice, recommendations and responses are not produced by the connector itself.